**Should I list `10.0.0.0/8` in `gatewayInternalNetworks` too?**

*Part of our network is on private addresses, so I thought I'd declare everything internal for completeness.*

Leave private ranges out. The `gatewayInternalNetworks` managed setting (Claude Code v2.1.268 or later) is for internal networks numbered from public IPv4 space you own, and no listed block may overlap private address space:

- `10.0.0.0/8`
- `172.16.0.0/12`
- `192.168.0.0/16`
- `127.0.0.0/8`
- `169.254.0.0/16`
- `100.64.0.0/10`

Declaring them is unnecessary, because `/login` already accepts a Claude apps gateway in those ranges without the key. It is also harmful: an entry that breaks a validation rule makes Claude Code refuse new gateway sign-ins on that machine.